A one-off need, such as annotating a single Claude API request, is no reason to change a Python client that the rest of the program uses. The Anthropic Python SDK can produce a copy of the client that holds the original middleware (functions that run around each HTTP request) followed by the additional middleware. The request is then sent through the copy. Avoid closing it afterward, because the copy and the original share one HTTP client. The method that makes this copy is `with_middleware()`:

```python
# annotate is a middleware function written by the developer
client_copy = client.with_middleware(annotate)
```